Seeing a message about contacting the Support team while attempting to delete a Claude Console organization means that the Admin cannot finish the deletion alone in Console settings. The message indicates that this organization is one that cannot be deleted via the self-service pathway. To get it deleted, the Console Admin needs to contact Anthropic's Support team.